Kenji is hunting the commit that broke a test, and he has Claude Code working in an isolated git worktree, a separate checkout kept apart from his main one. When Claude tries to automate the search with `git bisect run`, the command is refused.

Claude Code 2.1.325 tightened worktree isolation. An isolated worktree session or agent is refused `git bisect run`, `git maintenance register|start` and the set-up commands of `scalar`, and it is told what still works.

The same release affects his team's custom `WorktreeCreate` hook, which prints the path of the worktree it makes. EnterWorktree now refuses that path if it goes through a symlink inside the project. The fix is to have the hook print the real path instead of the symlinked one.